# Case Study: A Recipe-Tagging Pipeline and Its Shared Prefix

Consider a publisher that tags recipes through the Claude API. Every recipe is its own short conversation, and all of them open with the same system prompt describing the tag taxonomy. The team looks at prompt caching first for good reason: in Anthropic's measurements it was the largest single cost lever on every model and benchmark tested, and at high hit rates it cut agent-loop cost several-fold.

Their first attempt turns on automatic caching alone. That mode amortizes only inside a single conversation, so thousands of separate recipes gain little from it, and used alone it can be a pure surcharge. The better fit is an explicit breakpoint, a `cache_control` marker set by the developer, on the static system prefix. Anthropic's cookbook shows the size of the effect in one worked example: a queue of independent tasks cost roughly half as much per task after that one marker was added. For the publisher's longer research agent, the robust arrangement combines both: one explicit breakpoint on the static prefix, with top-level automatic caching covering the growing tail.

Two cautions shape the rollout. The taxonomy prompt is short, and each model sets its own minimum cacheable prefix. A later model change could stop it from caching, or start it caching, so the team re-checks after every such change.

Proof comes from usage fields, since reading code cannot confirm a hit. On the warmed-up agent loop, `cache_read_input_tokens` should dominate `input_tokens`, and `cache_creation_input_tokens` should amount to about one turn. Another pattern normally signals a cache-breaker. Input that is mostly unique per request, such as the recipe text itself, can never cache, and misses from concurrent batches are artifacts. Neither counts as a breaker, and neither has a fix.